**Q: Am I right that Zoom's Marketplace API has two separate calls for entitlements, with one of them tied to a particular user ID?**

You are. The Zoom plugin's Marketplace reference, in Anthropic's knowledge-work-plugins repository, lists two GET operations for entitlements:

```
GET /marketplace/monetization/entitlements
GET /marketplace/users/{userId}/entitlements
```

The first gets app user entitlements, and its operation ID is `getAppUserEntitlementRequests`. The second gets a user's entitlements, takes `{userId}` in the path, and has the ID `getUserEntitlementRequests`. The two IDs differ only by the word `App`. Both operations belong to the App tag of the Zoom Marketplace API and use the base URL `https://api.zoom.us/v2`.